**Q: What order do I do this in? We have Legacy ZDR, and some of our customers aren't eligible for zero data retention.**

Set up the workspace with 30-day retention for those end customers before you send their requests to the models that the Platform Zero Data Retention terms cover.

For a company with Legacy ZDR, accepting those terms in the Verification Portal gives its workspaces access with zero data retention (ZDR) to the covered models. Once access is on, it reaches every workspace without 30-day retention in the organization that serves your end customers. The Default Workspace is included. Requests from an ineligible end customer that pass through such a workspace would therefore be covered by that access.